Extracting prognostic and predictive biomarkers from multimodal healthcare datasets is one task a healthcare organization might bring to Claude. Others include pharmacogenomics research, precision medicine initiatives, better strategies for stratifying patients, and the design and optimization of clinical trials with patient selection. The Claude Desktop App desktop extension intended for such work is the ToolUniverse integration, with its 600+ vetted scientific tools.